While debugging his team's Model Context Protocol (MCP) client, Arjun sees a server answer a tool call by asking for the user's project folders. He knows the folder path but not where the reply belongs.

The server has sent a `roots/list` input request, part of MCP Roots, the feature through which clients expose relevant filesystem locations. In protocol version `2026-07-28`, the client's answer travels inside `inputResponses` on the retried request. The result looks like this:

```json
{
  "roots": [
    {
      "uri": "file:///home/user/projects/myproject",
      "name": "My Project"
    }
  ]
}
```

Arjun places this result in `inputResponses` and sends the original request again. Each entry in `roots` has a `file://` URI and may have a display name. Roots is deprecated as of `2026-07-28`, so his existing client SHOULD eventually pass directories through tool parameters, resource URIs, or server configuration.